**`--reference-audio` for Segments 2..N**

`--reference-audio` is the mandatory voice continuity anchor on Segments 2..N in the QuickDesign UGC video pipeline (quickdesign plugin). These segments are generated in parallel, each pointing the flag at Segment 1's extracted audio. `--reference-image` takes the edited image in angle-cut style or the same original in single-reference style. Every call is one Seedance API hit with no TTS, voice clone or lipsync overlay, as Seedance 2.0 matches the voice natively.

```bash
quickdesign video generate \
  --provider seedance \
  --reference-image <segN-ref.png> \
  --reference-audio <seg1-audio.mp3> \
  --aspect-ratio 9:16 --duration <Ns> --resolution 1080p \
  --wait -o <segN.mp4> \
  -p '<@Image1 + action + dialogue + no-music + no-subs + 9:16>'
```